**The `init` command of the MCP tunnel setup component, run more than once**

`init` is the command that the setup component executes when provisioning an MCP tunnel on Claude Platform (research preview) through Docker Compose with programmatic access:

```bash
docker compose run --rm setup
```

It is idempotent over the `data/` directory. On a repeat run it picks up the tunnel ID and the certificate authority (CA) saved there earlier, and it never creates a second tunnel. The exception concerns the CA: an empty `data/` or a changed `TUNNEL_ID` causes a new one to be generated and registered, subject to the limit of two active certificates.